A Friday upgrade went badly, and Mei, a release engineer, wants to return the proxy in front of her Claude Code runners to the earlier version. Her firewall currently stops those runners from reaching Anthropic on their own.

Before she rolls back a self-hosted Agent Proxy update, she reopens the runners' direct access to the Anthropic API. This has a side effect she should plan for: while that access is open, sessions can reach the Anthropic API directly too.

Some of her runners register directly rather than through the proxy. On those runners, sessions still go through the proxy, but with tokens that also work without it. The procedure for applying the runner egress rule tells Mei when to close direct API access again.